**Video SDK is the wrong pick for embedding an ordinary Zoom meeting, yes?**

Yes, according to the `/build-zoom-meeting-app` skill in the partner-built Zoom plugin for Claude, found in the GitHub repository anthropics/knowledge-work-plugins. The skill lists "Using Video SDK for normal Zoom meeting embeds" first among its common mistakes. Actual Zoom meetings belong on Zoom's Meeting SDK, and the skill's workflow tells Claude to route users there when real meetings are what they need. The workflow's opening step, confirming whether the user wants a Zoom meeting or a custom video session, settles this choice before any other work.